Killing the process outright is the wrong way to stop a Python always-on worker for self-hosted Claude Managed Agents (beta). Before it exits, the worker should stop the work item it is handling and upload any memory files that changed. It gets to do both when its asyncio task is canceled. Register the task's `cancel` method for the interrupt and terminate signals, then await the `EnvironmentWorker` task while suppressing `asyncio.CancelledError`:

```python
worker_task = asyncio.create_task(worker.run())
loop = asyncio.get_running_loop()
loop.add_signal_handler(signal.SIGINT, worker_task.cancel)
loop.add_signal_handler(signal.SIGTERM, worker_task.cancel)
with contextlib.suppress(asyncio.CancelledError):
    await worker_task
```